**File access rules (Microsoft 365)** is a Claude for Government setting for Claude for Microsoft 365, the add-in for Excel, Word, and PowerPoint. Its rules block Claude on files with chosen Microsoft Purview sensitivity labels, or block attaching those files. A rule can **Block** matching files or **Allow only matching files**, and none exist by default. On a blocked file, members see "Claude is unavailable for this document". If the add-in cannot read a file's label, the file counts as blocked for every feature that has a rule covering it.